# Decision guide: which reply mode and guest policy apply in a Claude Tag channel?

The `anthropic_beta_claude_tag_slack_channel` data source in the Anthropic Terraform provider (public beta) reports six settings for a Slack channel set up for Claude Tag: `enabled`, `environment_id`, `guest_policy`, `instructions`, `model` and `reply_mode`. Two of them, `reply_mode` and `guest_policy`, are resolved by different rules.

**To find how Claude takes part in the channel, check `reply_mode`.**

- If the channel stores a reply mode, it is one of `always_awake`, `automatic`, `mention_only` or `thread`.
- If it is null on the channel, none is stored yet. Ask next whether a reply mode was chosen in Slack. If one was, Claude follows it.
- If nothing is stored and nothing was chosen in Slack, Claude follows `automatic`.

Looking at the workspace does not help with this question. Only a channel stores a reply mode, no settings level passes one on, and the value is always null on a workspace. Storing one is also a one-way step: a stored reply mode can be changed afterwards, but it can never be cleared.

**To find what Claude does while a Slack guest is in the channel, check `guest_policy`.** Its nested options are `allow`, `channel_only` and `restrict`. Here the settings levels above the channel do matter, because the nearest level that sets the policy decides.

The same nearest-level rule holds for `environment_id`, for `model` and for `enabled`, which says whether Claude is on.